**Five checks before touching a file that Claude asked for**

Confining file access to one directory takes several layers. First, confirm that the path starts with `/memories`. Second, resolve it to canonical form and verify that the result remains in the memory directory. Third, refuse `../`, `..\\` and other traversal patterns. Fourth, look out for URL-encoded sequences such as `%2e%2e%2f`. Fifth, rely on the language's own path security utilities. These are the path traversal safeguards recommended for the Claude API's memory tool. In Python, the canonical check can be one line:

```python
from pathlib import Path

def ensure_inside(path: str) -> None:
    Path(path).resolve().relative_to(Path("/memories").resolve())
```